Volunteers at a refugee-welcome charity want a chat tool that explains bus routes and library hours. Newcomers write in Amharic, Georgian, Ukrainian and Spanish, and the developer has drafted a filter that rejects every message outside the Latin alphabet, assuming the model cannot read it.

The filter can go. Claude processes input and generates output in most world languages that use standard Unicode characters, so messages can be sent through the Claude API in the script in which they were typed.

Quality is not identical everywhere. Claude's multilingual performance varies by language and is particularly strong in widely spoken ones such as Spanish. In languages with fewer digital resources, Claude still keeps meaningful capabilities. The developer should test the tool with real questions in each language that the charity serves before the volunteers rely on it.